**Q: Claude Code won't start ultrareview anymore. The only recent change is that our Owner enabled self-hosted environments. Related?**

Yes, that is documented behavior. Claude Code refuses to start ultrareview while the **Allow self-hosted environments** setting is on. That setting, found on the **Cloud environments** admin page at claude.ai/admin-settings/cloud-environments, is what an Owner turns on so that cloud sessions can execute on infrastructure your organization operates.

The refusal is tied to the setting being on, so a team that relies on ultrareview should account for it when deciding whether to enable self-hosting. Self-hosted environments are in public beta for Team and Enterprise organizations, and the setting is off by default.